**I'm new to this. My contract dispute is about a sale of goods rather than services. Will the claude-for-legal claim chart pick up on that?**

It is written to do so. The claim-chart skill in Anthropic's claude-for-legal repository has a specific rule for breach of contract claims that involve goods in a jurisdiction that follows Article 2 of the U.C.C., which the skill describes as all 50 states except Louisiana. In that case Claude is told to load the U.C.C. breach elements: conforming tender; acceptance, rejection or revocation; cure; cover; and the seller's remedies. It does not swap them in silently. The instruction is to present the U.C.C. elements alongside the common-law breach elements and let the user pick which list the chart should use.